**I'm setting `Thread` directly on my requests in Go, and the SDK isn't auto-resuming paused turns. I thought automatic resuming covered everything?**

It doesn't. In the Resumable Messages beta on the Claude API (header `resumption-2026-10-08`), the SDK's automatic resuming leaves out three kinds of call:

- token counting
- the Message Batches API
- requests where you set `thread` yourself (spelled `Thread` in C# and Go) without the thread helper

Your case is the third. Switch to the SDK's thread helper, which resumes a turn for you under automatic resuming, or resume by hand: send a continue request from the latest paused response, with empty `messages` and the resumption token. For batches, you resume a paused turn by sending its token in a later batch.